**Labelling records with the CAD tool behind them**

If a second CAD connector joins Fusion, older records will need filtering by which tool produced them, and that only works if the label is already there. A blank label is also ambiguous, since it looks the same as a check nobody made. For these reasons the CAD adapter reference in the Claude for Manufacturing plugin marks both variant manifests and geometry estimates with `fusion`, or with `none` when the content was hand-authored, in a field called `cad_backend`.